Nadia builds the booking site for a small chain of climbing gyms by herself. She has no designer on the team, and "looks fine to me" is the only feedback she gets. She wants someone to go through her screens in an organized way.

The design-critique skill is meant for this. A skill is a file of instructions that Claude follows, and this one belongs to the Design plugin in Anthropic's GitHub repository anthropics/knowledge-work-plugins, at `design/skills/design-critique/SKILL.md`. It gives structured feedback on usability, hierarchy and consistency, and it applies at any stage from exploration to final polish, so Nadia's rough sketch and her finished page both qualify.

The plugin is designed primarily for Cowork, Anthropic's agentic desktop application, and also works in Claude Code. It installs with:

```bash
claude plugin marketplace add anthropics/knowledge-work-plugins
claude plugin install design@knowledge-work-plugins
```